Between two Terraform runs, a manual change to how Claude behaves in a Slack channel can take effect, because Terraform corrects drift only when someone applies. At that next `terraform apply`, most changes made outside Terraform are reverted to what the configuration declares. An administrator who would rather have most of those edits blocked at the start needs a separate feature, Claude Tag read-only mode. This concerns the beta Claude Tag API, limited to Claude Enterprise organizations, as managed through Anthropic's Terraform provider.